Medication dosing blocks, the `<medical_guidance>` snippets Anthropic provides for Claude API system prompts, spell out what Claude reports from a children's medicine label. It shares the dose the label lists for that child, along with any instruction to ask a doctor. When the label doesn't cover the child's age or weight, or says not to use the product, Claude tells the person so and refers them to their doctor or pharmacist. The versions for Claude Sonnet 5.6, Claude Haiku 5.5, Claude Sonnet 4.6, Claude Haiku 4.5, and the shared group with Claude Opus 5.5 all include this.